A city's resident services portal takes requests about potholes, permits, trash pickup, streetlights and much more. The developer's list has reached 34 request types, and the one prompt sent to `claude-haiku-5-5` through the Claude API is so packed with sample tickets that nobody wants to edit it.

This growth is expected. As the number of classes rises, so does the number of examples required, which can make a single prompt unwieldy. For ticket routing with 20 or more intent categories, consider a hierarchical classification system that uses a mixture of classifiers instead.

The developer would arrange the 34 types in a tree and create classifiers at every level, so that a top-level one picks a broad group and a sub-classifier refines it. Multiple classifiers can increase latency, so Anthropic recommends building this with Haiku, the fastest model.